build-pages is the skill in the Agility CMS plugin for Claude that explores and changes the page structure of an Agility CMS site. It is meant for requests such as seeing the page tree or sitemap, reading a page, creating a page or folder, and adding components, which are also called modules, to a page.